A bookkeeper moved tokens between two of her company's own wallets several times last month and now wants to confirm that each outgoing leg was matched to its incoming leg and that no purchase was missed.

The TRES Finance report for this is Cost Basis Inventory, API type `COST_BASIS_INVENTORY`, in the Cost Basis Reports category. The tres-report-advisor catalog in the TRES Finance plugin for Claude Code describes it as a sub-transaction level view of how each acquisition builds the cost basis stack. It has a single raw_data tab of 11 columns, among them TX Hash, Sub TX Index, Acquisition Date, Quantity, Unit Cost, Total Cost, Is Taxable and Is Internal Transfer.

The catalog gives three uses: verifying that all acquisitions are tracked, auditing that internal transfers are paired correctly, and tracking non-taxable inflows.